"It just sits there," reads the bug ticket at a driving school. The PHP page that should show an agent rearranging lesson slots stops at the call that subscribes to progress, and the next line is never reached.

One known cause lies in the HTTP layer. The Claude Managed Agents PHP SDK opens a session's live event stream with `streamStream()`, and PHP's default PSR-18 client (PSR-18 is PHP's standard HTTP client interface) buffers responses. A session event stream is open-ended, so a buffering client never returns from it.

The fix is a Guzzle client created in streaming mode and passed as the `transporter` request option:

```php
$stream = $client->beta->sessions->events->streamStream(
    $session->id,
    requestOptions: ['transporter' => new GuzzleHttp\Client(['stream' => true])],
);
```

The returned stream can then be looped over with `foreach`. Only `streamStream()` calls need this change; the SDK's other calls stay on the default client.